The visual-design criteria in the Canopy build plan describe how the Canopy project management app should look. The plan, `prompts/canopy/BUILD_PLAN.md` in Anthropic's archived repository anthropics/riv2025-long-horizon-coding-agent-demo, asks for the forest canopy palette to be applied consistently and for spacing to follow an 8px grid. Animations must be smooth at 60fps, and every interactive element needs a visible focus state. The dark theme must be "fully polished (not an afterthought)."